**We're writing our own fallback for refusals, and our prompts rely on caching. Do we pay the cache cost again on the second model?**

Not necessarily. The feature to look at is fallback credit. When a Claude Messages API request ends with `stop_reason: "refusal"`, meaning Claude declined to respond, the usual remedy is a retry on another Claude model. If you build that retry yourself, as you plan to, fallback credit can save you from paying the prompt-cache cost twice, once for the refused attempt and once for the retry. Check where fallback credit works before you count on the saving, and confirm that your platform and model support the fallback approach you've picked.